**Lint rules for outgoing requests in an async tools application (Claude Messages API)**

Async tools on the Claude Messages API let an application answer a slow call with a `tool_result` marked `"status": "running"` and supply more output in late results, which are later `tool_result` blocks with the call's `tool_use_id`. A late result that keeps the `"running"` status is a progress update. These four rules are meant for a check that the application runs before each request.

**L1. No empty Claude response in `messages`.**
*Detect:* a stored response whose `content` has no blocks.
*Why:* the API raises no error when such a response precedes a late result, so nothing else flags it. The cost is behavioral: Claude might call the `wait` tool and not report the result.

**L2. Buffered output leaves as one block.**
*Detect:* a sender that issues a request for each piece of output, or two results for one call in a message.
*Why:* a progress update is paid for with a request and a response from Claude. Collect what arrives between requests, join text with line breaks, and use the `status` of the newest output. Late output isn't joined to the call's first running result.

**L3. Progress text is new and says that work continues.**
*Detect:* lines already sent for this call, other than the job ID, or no sign that the job is unfinished.
*Passing example:* `Job 12: 120 of 228 tests done so far. FAILED test_login`. It names the job, "so far" shows that the run is incomplete, and the failure is fresh output.

**L4. Late results grant no approval.**
*Detect:* an approval flag for a risky call that was set by a message delivering late results.
*Why:* that message uses the `user` role and can directly follow Claude's `end_turn`, yet it is the application delivering tool output. It isn't the user's consent.